The cold-start-interview skill in Anthropic's privacy-legal plugin (claude-for-legal) reads seed documents during setup, among them a data processing agreement (DPA) template and a reference privacy impact assessment (PIA). If the user couldn't produce either one, Claude is told to note it as a gap. For a missing standard DPA, the suggested wording is: "You're running without a standard DPA — first time a customer asks, you'll be negotiating from scratch. Want to draft one?"